`/leave-tracker` and `/log-leave` are leave skills in the employment-legal plugin of Anthropic's claude-for-legal repository, and both depend on what the user said about an HRIS (human resources information system) during cold-start setup. With HRIS access, the tracker pulls leaves automatically. Without that access, it runs off a local register file that the user updates manually. Leaves that are currently open get added to the register with this command:

```
/employment-legal:log-leave
```